The 2026 State of AI Agents Report found that the impact of AI agents extended beyond engineering. In its survey, run by Anthropic and the research firm Material, data analysis and report generation (60%) and internal process automation (48%) ranked among the highest-impact use cases. In addition, 56% of organizations planned to implement agents for research and reporting over the next year. Anthropic published the findings on December 9, 2025.